When a request to Claude involves working with the user's own files, Claude automatically draws on a set of capabilities for handling that work, so the user only has to ask for the outcome. Those capabilities belong to Claude Cowork, which Anthropic has made part of Claude. One exception remains, since in some organizations Cowork is still provided separately.